**Connector management on the Group configuration pages**

The Group configuration pages in Claude for Government gained connector management in release 2026.08.26.1. There, tenant admins and organization owners can add connectors for one directory group or override connectors that the group inherits. Changes made this way appear as new activity types in the Compliance API feed.